**Running a Claude Agent SDK agent once per job, with no server**

For work where a process takes a single prompt, handles it and exits, a Claude Agent SDK agent does not need an HTTP server at all. Have a queue worker or a cron entry start the container on whichever host you like. The Claude Cookbook's Python hosting notebook labels this setup tier 1a within its Docker tier, and the SDK's hosting guide lists it as pattern 1, ephemeral sessions.